`api_key_requester_unconfirmed` and `sandbox_egress_restricted` are error codes that the Claude API's beta Update API Key endpoint, `POST /v1/organizations/api_keys/{api_key_id}`, can return. The HTTP status for each of them is 403. A client finds the code in the response body under `error.details.error_code` and can use it to tell the two failures apart, since they share a status.